# Worked example: a repository-synced plugin fails its scan in Claude Enterprise

An engineering team on the Claude Enterprise plan keeps a release-notes plugin in a repository and syncs it to the organization. Skill and plugin security scanning, which checks new versions for signs of misused access, is on.

**A sync brings in a change.** A developer adds a hook to the plugin, and the next sync delivers the new version. Claude scans a synced plugin every time a sync brings in a new version, and the scan includes both the skills and the hooks in the plugin, so the new hook is examined. A colleague who added a plugin directly to the organization's library would trigger a scan too, since library additions are scanned whoever makes them.

**Members wait.** An update, like a brand-new plugin, can't be used before its scan passes or ends in a warning. During that time, members continue with the earlier version if the plugin says it is still available.

**The scan fails.** There are two possible outcomes for members:

- If the plugin says the previous version is still available, they keep that version.
- If it doesn't, they lose the plugin until some version passes, ends in a warning, or is allowed past the scan.

**The administrator checks.** The person who manages the organization's plugins opens **Organization settings**, where results appear on the **Inventory** tab or the **Plugins** page and under **Requests**.